**Identifying gateway users by Microsoft Entra ID's `oid`**

An admin of the Claude apps gateway may want each person recognized by Microsoft Entra ID's `oid` claim, or by some other named field of the id_token, instead of by the `sub` claim. Claude Code 2.1.312 (October 27, 2026) made that choice possible. The gateway setting that selects the identifying claim is called `oidc.user_id_claim`.